**Q: I'm new to this. If Anthropic's enterprise safeguards watch for misuse, doesn't Anthropic or a cloud provider have to keep my company's data?**

According to Anthropic, no. Anthropic says that Enterprise Frontier Safeguards (EFS) provides state-of-the-art detection of sophisticated misuse while remaining compatible with zero data retention, abbreviated ZDR. Zero data retention here means that neither Anthropic nor any cloud providers retain enterprises' data. Anthropic gave this description on November 23, 2026, when EFS was in public beta, alongside its interview with KPMG's Todd Lohr.

Lohr, KPMG US Vice Chair and Head of Client Technology & Innovation, said in that interview that data retention was what stood out to him about EFS. He described one key tenet of the safeguards architecture as the ability for KPMG to retain data in cloud infrastructure that it controls.